**Q: We have negotiated pricing. My plan is to get Claude Models on Google Cloud (Anthropic managed) running this week and have the discount applied retroactively once the paperwork catches up. Any problem with that?**

Yes, that order will cost you. A discount can't be applied to usage that has already happened, so calls you make before it's in place won't be repriced afterward.

If you hold an existing discount, talk to your account representative first, before beginning any setup step for Claude Models on Google Cloud (Anthropic managed). Either your Anthropic representative or your Google Cloud representative is the right contact. Make that call ahead of the first step, which is subscribing in Google Cloud Marketplace.